**We use threads and server-side fallback. Are async tools off the table?**

*A teammate says that those two features block async tools completely. True?*

That overstates it. Async tools, the Messages API feature on Claude Opus 4.8 and newer where a call gets a `status: "running"` result now and its outcome later, are unavailable with two features: batch processing and compaction on demand. The `thread` field and server-side fallback belong to a different group, which has limits when combined with async tools. Server tools, the MCP connector and programmatic tool calling are in that second group too. Look up the limits for each one that your agent uses before you design the loop, and keep async tools out of batches and compaction on demand.